The `code_execution` tool, which lets Claude run code in a sandboxed container, has a version requirement when it shares a Claude API request with web search or web fetch tools dated `_20260209` or later. The version must be `code_execution_20260120` or later, because the API rejects older code execution versions alongside those web tools. Include it when the application needs code execution for its own purposes, such as data analysis, file processing or visualization.

```json
{
  "tools": [
    { "type": "web_search_20260318", "name": "web_search" },
    { "type": "code_execution_20260120", "name": "code_execution" }
  ]
}
```